The trade-study-report skill in Claude for Manufacturing formats its decision memo according to the plant's own trade study template, which is a controlled document per `../../../shared/artifact-style.md`. If the plant has no template on file, the memo uses a plain neutral format and names the template that is missing. The house artifact style is permitted for a separate internal comparison view, but the memo itself never uses it.